**`reload cert failed` in the MCP tunnel proxy log**

`reload cert failed` can appear in the `mcp-proxy` log while you renew your own server certificate on a Claude Enterprise MCP tunnel. When no reload follows it, the proxy is still serving the old certificate, and you need to correct the files. A log with neither this failure nor `TLS certificate reloaded` means something else: the proxy didn't see the files, so check that you wrote them to this install. That diagnosis assumes you didn't use `mv` or `install` on Docker Compose.